Escalation triggers, in the legal-response skill of Anthropic's Legal Productivity Plugin, state when a response template should not be used. The skill's Template Creation Guide devotes its fifth step to defining them. It asks which situations should not use the template and which characteristics indicate that a matter needs individualized attention. The guide adds a requirement about wording: "Be specific: vague triggers are not useful".